**Q: Does Palo Alto Networks expect AI to change how software gets built, or only to speed up the existing steps?**

Its CEO's hypothesis is that the process itself will change. In the Claude Platform case study on Palo Alto Networks, Director of Engineering Gunjan Patel said: "Software development lifecycle was designed before the AI era, and our CEO's hypothesis is that it's going to change. We probably won't have all these stages and complicated software development processes." This is a hypothesis and a prediction, as the word "probably" signals. At the time of the case study, Patel and his team were mapping out how AI will reshape development processes that have remained unchanged for decades.